**`linked_organization_billing_unavailable` in a `/v1/chat/completions` stream**

`linked_organization_billing_unavailable` is the Claude Platform linked billing (beta) error that can cut a streamed reply billed to a customer's organization. On the Claude API's `/v1/chat/completions` endpoint, the HTTP status is already `200` at that point. The error arrives as a last `data:` line holding an OpenAI error object, and no `[DONE]` follows it. The field to match is:

```text
error.code  billing_error
```

This endpoint puts the error type in `error.code` and doesn't send the longer code name.